**How to Go from a Link to a Live Site with WeInc's Copy Any Design Plugin**

These steps follow WeInc's description of Copy Any Design, its plugin in the Claude marketplace for rebuilding a website design with your own name and words.

1. **Sign in to WeInc.** The plugin needs a WeInc account. If you do not have one, you can create it for free at the point when Claude asks you to sign in.

2. **Share the design you want.** Give Claude a link to any public page, a screenshot or a mock-up. If you made the design in Claude Design, its shared link works too.

3. **Make the request.** WeInc's listing suggests wordings such as "Copy this website's design for my bakery" and "Screenshot to website".

4. **Open the preview.** A preview link comes back in the chat. WeInc says that it arrives in under a minute, and usually within half a minute.

5. **Ask for changes.** The listing's example requests include "Make it closer to the original" and "Use my own photos".

6. **Approve publication.** According to WeInc, nothing goes public without your yes. Once you agree, Claude can publish the site to a free weinc.app address.

7. **Connect a domain if you have one.** Claude can also connect your own domain through the plugin, which is part of a paid WeInc plan.